**Matching plugin usage rows to Plugins API records**

To connect a usage row to one of the organization's own plugins, a report needs the identifier that the Plugins API also uses. The Claude API's plugin analytics puts it on the row if there is a match and the ID is known, and returns null otherwise. The numbers on such a row are not guaranteed to belong to that plugin alone, since activity from other plugins sharing its name may be included. In Get Plugin Usage responses (`/v1/organizations/analytics/plugins`), the identifier is found in `organization_plugin_id`.